The Zoom plugin's `build-zoom-video-sdk-app` skill, part of the anthropics/knowledge-work-plugins repository, names two outside resources for Zoom Video SDK, the kit for building custom video sessions. The official documentation is at https://developers.zoom.us/docs/video-sdk/, and the Zoom developer forum is at https://devforum.zoom.us/. The skill lists these links alongside its own platform guides and Zoom's official sample repositories.